**Two needs in a multistep Skill task, and what meets each**

An author packaging a complicated operation as an Agent Skill usually wants two things: no validation step dropped, and a visible record of progress. The first comes from breaking the operation into clear, sequential steps, which keeps Claude from passing over a critical check. The second comes from a list that Claude pastes into its reply and marks off item by item, readable by the developer as well. The step sequence is called a workflow, and the copyable checklist is advised when that workflow is particularly complex.